**Why did MCP need a whole proposal just to pick a JSON Schema version? Surely the spec already named one?**

It didn't. When SEP-1613 was created on 2025-10-06, the Model Context Protocol (MCP) specification did not explicitly say which JSON Schema version applied to schemas embedded in MCP messages. Community discussion in GitHub Discussion #366 and PR #655 showed implementations split between draft-07 and 2020-12.

The proposal named three problems that followed: validation failures between clients and servers that assumed different versions, implementation divergence across SDK ecosystems, and developer uncertainty that forced arbitrary version choices. SEP-1613 resolved the ambiguity by making 2020-12 the default. It is now a Final historical record, and the current MCP specification and changelog hold the authoritative requirements.